A freelance translator named Tobias has a project folder crowded with drafts, glossaries and client notes. He would like Claude to take over a job in that folder, but he has never delegated work to it and does not know where to begin or in what order.

Getting started with Claude Cowork, the product for handing complete tasks to Claude, comes down to three basics:

1. Set up folder access and connectors. Claude Cowork works directly with files on the computer and with connected tools, as well as the browser.
2. Delegate a first task to Claude.
3. Review Claude's plan before Claude makes changes on the machine.

For Tobias, that means giving Claude Cowork access to the project folder, handing over one job such as organizing the drafts by client, and reading the plan before the changes happen.